**Q: My PreToolUse hook rewrites a tool's input and adds a custom key. After an SDK upgrade that key disappears. Does the same happen with `canUseTool`?**

The key is being dropped by validation. In version 0.3.300 of the TypeScript Claude Agent SDK, `updatedInput`, the modified input that a hook callback returns, started being validated like Claude's own input, and unknown keys are dropped. This applied to two kinds of hook callbacks: PreToolUse and PermissionRequest.

`canUseTool` was unchanged by that release, so the new validation didn't extend to it. In your PreToolUse and PermissionRequest callbacks, make `updatedInput` something that would pass as Claude's own input, and don't count on extra keys getting through.